`DefaultConfig` and `Configs` are the two layers inside the Go struct `anthropic.BetaManagedAgentsAgentToolset20260401Params` for Claude Managed Agents. The first, of type `anthropic.BetaManagedAgentsAgentToolsetDefaultConfigParams`, holds defaults like the permission policy; the second adjusts single tools. The whole struct reaches the agent through the `OfAgentToolset20260401` variant of a `Tools` element. The `auto` policy shown needs Go SDK 1.72.0 or later.

```go
Tools: []anthropic.BetaAgentNewParamsToolUnion{{
    OfAgentToolset20260401: &anthropic.BetaManagedAgentsAgentToolset20260401Params{
        DefaultConfig: anthropic.BetaManagedAgentsAgentToolsetDefaultConfigParams{
            PermissionPolicy: anthropic.BetaManagedAgentsAgentToolsetDefaultConfigParamsPermissionPolicyUnion{
                OfAuto: &anthropic.BetaManagedAgentsAutoPolicyParam{},
            },
        },
        Configs: []anthropic.BetaManagedAgentsAgentToolConfigParamsUnion{
            {OfWebFetch: &anthropic.BetaManagedAgentsWebFetchToolConfigParams{Enabled: anthropic.Bool(false)}},
            {OfWebSearch: &anthropic.BetaManagedAgentsWebSearchToolConfigParams{Enabled: anthropic.Bool(false)}},
        },
    },
}},
```